**Inviting a team lead as an administrator**

Kwame maintains internal tooling for a game studio that has a Console organization. His script adds engineers and finance staff without trouble, and now he has been asked to bring in a new engineering head with full administrative standing.

The script uses the Claude API's Create Invite endpoint, `POST /v1/organizations/invites`, where the accepted `role` values depend on the organization type. Console and API organizations accept four roles: `user`, `developer`, `billing` and `claude_code_user`. The `admin` role cannot be assigned through the API.

Kwame can invite the engineering head with one of the four accepted roles, for example:

```json
{
  "email": "user@example.com",
  "role": "developer"
}
```

The remaining request value, `managed`, is not on the list for Console and API organizations. It belongs to Claude Enterprise organizations, which accept `user` and `managed`.